**Why two return values from the Go tool constructor?**

*`toolrunner.NewBetaToolFromJSONSchema`, Claude Go SDK. What goes in, what comes out?*

Three arguments go in: the tool's name, a description string, and a handler function. The SDK reflects on the handler's input struct to build the JSON schema, so the schema is not one of the arguments. Two values come out, the tool and an error, and you should check the error before using the tool. This helper belongs to the tool runner, which is in beta.

```go
calculateSum, err := toolrunner.NewBetaToolFromJSONSchema(
	"calculate_sum",
	"Add two numbers together.",
	func(ctx context.Context, input CalculateSumInput) (anthropic.BetaToolResultBlockParamContentUnion, error) {
		return anthropic.BetaToolResultBlockParamContentUnion{
			OfText: &anthropic.BetaTextBlockParam{Text: fmt.Sprintf("%d", input.A+input.B)},
		}, nil
	},
)
if err != nil {
	log.Fatal(err)
}
```

`CalculateSumInput` is a struct with integer fields `A` and `B` that carry `jsonschema:` tags.